When a client fetches a Managed Agents thread's events from the Claude API, it can attach an API version, a list of betas and a workspace ID as request headers. The version string goes in `anthropic-version`, the array of AnthropicBeta values goes in `anthropic-beta`, and the workspace string goes in `anthropic-workspace-id`. All three are listed as optional for the beta List Session Thread Events endpoint.